A meeting-notes service renews customer credentials from a worker that sometimes restarts mid-job. After a restart it reads the old credential from storage and sends it a second time.

Anthropic's full refresh sample for Linked billing in Claude Platform OAuth (beta) guards against this. A refresh replaces the refresh token, and resending the replaced one after 30 seconds ends the customer's connection. The sample therefore marks the stored tokens `on_hold` (the Python name) before the refresh token leaves the process, so a crash can't lead to a second send. It also holds a per-customer lock from reading the stored tokens until the new ones are stored.

The sample refreshes when the access token has less than 10 minutes left:

```python
REFRESH_MARGIN_SECONDS = 600
```

Call its refresh function for each customer more often than every 10 minutes, so that it always runs inside that margin.